Before you list, interrupt or archive the per-agent threads of a multiagent session, check that your requests opt in to the beta. Whether you run on Claude Models on Google Cloud (Anthropic managed), Claude Platform on AWS, Amazon Bedrock or the Claude API, Claude Managed Agents has beta status there. The beta header that session threads need is `managed-agents-2026-04-01`.